**Where credentials come from in a third-party Office deployment**

A user who needs credentials issued or reset for a third-party deployment of Claude's Office add-ins has to go to the organization's IT team, which manages those resources. Anthropic is unable to supply or reset them. Whatever the provider, admin consent and token issuance depend on Microsoft 365 with Entra ID, and the add-in (Claude for Word, Excel, Outlook, or PowerPoint) arrives through admin deployment or Microsoft AppSource. These conditions apply to every third-party connection path of Claude for M365.